**The organization's effort cap and a role's default effort**

The organization's effort cap is the highest effort level that a Claude Enterprise organization allows for a given model. It bounds the default effort level of a custom role, which is the level at which new conversations on the role's default model start. A role's default effort can't be higher than the cap for that default model. Lowering the cap below the current default effort also changes the default: it is lowered to match the new cap.